**Five misconceptions about the Claude Managed Agents session tool runner in Python**

The session tool runner is the object returned by `client.beta.sessions.events.tool_runner(...)`. These beliefs about it lead to broken clients.

**"It replaces my event loop."** The runner does three things: it executes allowed custom tool calls, sends their results and reconnects. Confirmations and the agent's messages are not its job. Keep a loop of your own on the async client to send the `user.message` and answer paused calls. Extend that loop's `"ask"` handling to `agent.custom_tool_use` events, and leave execution to the runner.

**"Any SDK version will do."** An older runner can run a denied call. Use the latest SDK.

**"The SDK decides what gets approved."** The decision on a paused call comes from your code, as in `"result": "allow" if approve(event) else "deny"` inside a `user.tool_confirmation` event. Your `approve` may consult a person or follow a rule you wrote, and it should deny when the run is unattended.

**"Function names and blocking calls are my private business."** Each function in `tools=[...]` is named as the custom tool is named on the agent. Neither an async tool nor `approve()` should block, so hand slow synchronous work to `asyncio.to_thread`:

```python
import asyncio
from anthropic import beta_async_tool

@beta_async_tool
async def run_tests(test_path: str) -> str:  # named as on the agent
    return await asyncio.to_thread(run_suite, test_path)  # run_suite: your blocking function
```

**"My loop is finished when its stream closes."** An SSE stream may fail or end early without raising any error. Your loop still has to reconnect until it reads `session.status_terminated`, or `session.status_idle` with a stop reason other than `requires_action`.